A high school debate coach who also writes code wants her students to vote on motions during their weekly video calls, without switching to another window. She wonders whether anything can live inside the meeting itself.

Zoom Apps can. They run inside the Zoom client during meetings and appear within the meeting interface, where participants interact with them. The Zoom plugin, a Claude plugin for planning, building and debugging Zoom integrations, has a use-case guide on this called "In-Meeting Apps". The plugin sits under `partner-built/zoom-plugin` in Anthropic's knowledge-work-plugins GitHub repository, and the guide is at `skills/general/use-cases/in-meeting-apps.md` inside it. The guide names polls, games and collaboration tools as examples of such apps. It also gives sample code for a poll, a collaborative whiteboard and a meeting timer, so the coach can start from the poll.